**Workspace IDs (`wrkspc_…`) on Claude Platform on AWS**

A workspace ID identifies the workspace that an API call targets on Claude Platform on AWS, the Anthropic-operated Claude offering that you reach through an AWS account. Its format is tagged: the prefix `wrkspc_` comes first, and an alphanumeric identifier follows. Inference requests and resource requests both target a workspace, so these calls carry the ID as the value of the `anthropic-workspace-id` header:

```text
anthropic-workspace-id: wrkspc_01AbCdEf23GhIj
```